Renaming a configuration key across forty service folders is slow in one company's internal engineering agent. The agent is able to start parallel workers, yet the logs show it opening the folders one by one on its own.

Those workers are subagents, helper agents to which the main agent delegates work. By default, Claude Opus 4.8 tends to spawn fewer of them. Prompting can steer the behavior: tell the model explicitly when subagents are desirable. A toy example for coding reads:

```text
Do not spawn a subagent for work you can complete directly in a single response (e.g. refactoring a function you can already see).

Spawn multiple subagents in the same turn when fanning out across items or reading multiple files.
```

The second rule covers the forty-folder job. The first keeps Claude Opus 4.8 from delegating small edits that it can finish in one response.